The `pre-meeting` skill in the Claude for Financial Advisors plugin bars web searches on Claude's own initiative but allows them when the advisor asks for one or gives specific guidance on when and where to use one. A general "use the web when it helps" does not count as specific. In those cases Claude searches as asked and no more widely, puts the results in the chat unless told they go elsewhere, and marks them as from the web and not from a vetted provider wherever they land.